**Annotated request: `POST /v1/oauth/revoke`, field by field**

In Linked billing (Claude Platform OAuth, beta), a connection is the record that ties a customer's Claude organization to a user profile in your organization. Your back end ends it with a POST to `https://auth.claude.com/v1/oauth/revoke` carrying a JSON body of this shape:

```json
{
  "connection_id": "ocon_01HV9Z",
  "client_id": "clid_01ABcDeFgHiJkLmNoPqRsTuV",
  "client_assertion_type": "urn:ietf:params:oauth:client-assertion-type:jwt-bearer",
  "client_assertion": "YOUR_CLIENT_ASSERTION_JWT"
}
```

| Field | Role |
| --- | --- |
| `connection_id` | The `ocon_…` value saved at link time, naming the single connection to end |
| `client_id` | Your app's client ID |
| `client_assertion_type` | The URN shown above, exactly as written |
| `client_assertion` | A JWT for your app's **Expected audience** |

The last three fields authenticate the app. From Python, `httpx2.post(url, json=..., timeout=10)` sends the body, and `httpx2` arrives with the Anthropic SDK.

**Choosing the target.** Whenever the connection ID is on hand, send it. The alternative is `user_profile_id`, which replaces `connection_id` and reaches further: all of this app's connections on the profile end, even one the customer created after your IDs were stored.

**Reading the reply.** `revoked_connection_ids` names what the call ended. An empty list tells you the call matched nothing, most often because the connection had ended earlier or the ID wasn't known. That behavior makes a `connection_id` request safe to send twice. It also means the list can't separate a finished job from a mistyped ID. To settle it, call `GET /v1/user_profiles/{id}` on the Claude API as your operator service account, with your client ID in `oauth_app_id` and the `user-profiles-search-2026-08-30` beta header, and read `connection_status.type`.